**`claude_design_enabled`**

`claude_design_enabled` is a boolean in the Claude Compliance API's effective organization settings, available at GET `/v1/compliance/organizations/{organization_id}/settings`. It reports whether members can access the projects that they have in standalone Claude Design. The admin setting is "Enable for your organization", for Claude Design. Designs that are artifacts fall under a different boolean, `artifact_type_design_enabled`, which reports whether members can create artifacts of Anthropic's built-in Design type.